**`fallback` blocks and `usage.iterations`: what each one records**

A `fallback` block is part of a response produced with server-side fallback, the Claude API beta (`server-side-fallback-2026-07-01`) that retries a refused request on another model. For debugging, these blocks supply the category of each refusal. Their companion field, `usage.iterations`, supplies the sequence: it lists each model that ran, first to last. Read the two side by side, because one tells you the order of the attempts and the other tells you what kind of refusal occurred along the way.